For a dry run, an engineer at a toy company intends to grab a spare bucket and a throwaway encryption key, wire them to the design team's brainstorming tool, and reuse the bucket for a sister organization afterward.

Two parts of that plan can't be walked back under Enterprise Frontier Safeguards (EFS), which is in beta on Claude Platform. First, attaching a customer-managed key, meaning a key created in your own key management service, to a workspace is permanent, and it turns off some features. Second, once a workspace uses a bucket, that bucket is tied to the organization, and the tie should be treated as permanent.

Before clicking save on the Claude Console's Data retention page, the engineer should choose the bucket that this organization will keep. The key is optional, so a dry run can skip it and use an Anthropic-managed key.